# Claude apps gateway: what it is and how its parts connect

Claude apps gateway is a service that an organization hosts itself and places between its developers' Claude Code clients and its model provider. Behind it, Claude Code can run through Amazon Bedrock, Claude Platform on AWS, Google Cloud, or Microsoft Foundry, with single sign-on (SSO), model access set per group, and telemetry in OpenTelemetry Protocol (OTLP) format.

## The connections

Two kinds of client connect to the gateway: Claude Code and Claude Desktop. Both reach it over HTTPS and present bearer tokens. The gateway runs inside the organization's infrastructure and has four further relationships:

1. It signs users in against the corporate identity provider (IdP).
2. It keeps authentication state in PostgreSQL.
3. It relays telemetry to the organization's OTLP collector.
4. It forwards inference requests to the upstream, meaning the model provider that answers them.

## Who holds which secret

The upstream API key or cloud credential exists only in the organization's infrastructure, where the gateway holds it. A developer carries neither. After authenticating through corporate SSO, the developer receives a short-lived bearer token.

## Where the server comes from

The gateway ships inside the `claude` binary. The executable that runs Claude Code on a laptop also starts the server when it is given the `gateway` subcommand and a YAML configuration file:

```bash
claude gateway --config gateway.yaml
```

Both the machine that runs the server and each developer's machine need Claude Code v2.1.195 or later.